A hardware store's product helper should look up current manufacturer specifications, stick to a handful of supplier sites, and search only a few times per question. The developer wrote all of those wishes as sentences in the system prompt and is unsure where real settings belong.

In the Claude Messages API (`/v1/messages`), live lookup is switched on by adding a `web_search` tool to the request's `tools`, and its configuration lives on that same tool entry. The cap on searches goes in `max_uses`, the supplier sites go in the tool's domain lists, and `user_location` is set there too.

Three versions exist to choose from: `web_search_20250305` for basic search, `web_search_20260209`, and `web_search_20260318`. Going past the cap produces the error code `max_uses_exceeded` in the result block, and an overly long domain filter list can trigger `request_too_large`.